A sales manager keeps hearing that AI agents are for programmers, and she doubts they have anything to do with the presentations she assembles from company notes. Notion product manager Eric Liu, whose company built External Agents on Claude Managed Agents, sees it differently. His view is that "Underneath, all agents are basically coding agents," and that this is unlocking many non-coding use cases. Someone creating a presentation for marketing or sales takes knowledge and generates an artifact, meaning a finished output such as a PDF or slides. Liu says that synthesis of information into an artifact is roughly the same workflow that works well in coding, and he sees it moving into the rest of knowledge work. By his reasoning, her sales deck follows the same pattern as a coding task.